Grace, a finance analyst, opens a colleague's export and sees that one developer apparently spent $228 on Claude Code in a single day. The real figure is a hundredth of that, because the export treated cents as dollars.

The numbers come from the Claude API's Claude Code Usage Report (`GET /v1/organizations/usage_report/claude_code`, response type `BetaClaudeCodeUsageReport`). Each entry in a record's per-model `model_breakdown` array has an `estimated_cost` object, and its `amount` is expressed in minor currency units, which for USD means cents.

```json
"estimated_cost": {"amount": 186, "currency": "USD"}
```

This value, for `claude-opus-5-5`, means $1.86 and not $186. The same developer's `claude-sonnet-5-5` entry has `"amount": 42`, which is $0.42 and not $42. Together they make $2.28. Grace checks the `currency` code and divides USD amounts by 100 before they reach her report.